Which inputs can narrow a hunt through past meetings, and are any of them mandatory? A freelance developer building an assistant for a sales team has to settle that before she requests permissions for her Zoom app.

The tool catalog in the `zoom-mcp` skill answers both parts. That skill belongs to the partner-built Zoom plugin for Claude in Anthropic's knowledge-work-plugins repository and documents Zoom's hosted MCP server, which offers meeting tools to AI agents. For `search_meetings`, it lists five key parameters: `q`, `from`, `to`, `page_size` and `next_page_token`. The catalog flags required parameters with an asterisk, and none of these five carries one. The skill's own example uses three of them:

```text
search_meetings
  q: "Q4 planning discussion"
  from: "2026-03-01"
  to: "2026-03-06"
```

The permission she must request is the OAuth scope `meeting:read:search`, described as "Search and view meetings".